**Starting remote Code sessions in the right folder**

A platform engineer supports a firmware team that works on a shared build server over SSH. The repository lives in the same folder for everyone, and she keeps repeating its path in onboarding messages so that developers open their Claude Desktop Code sessions there.

Claude Desktop v20.12914.0 (2026-12-31) added `startDirectory` to `sshConfigs` entries for third-party (3P) deployments. It names the folder on the SSH host where new Code sessions start. She adds the key to the build server's existing entry:

```json
"startDirectory": "~/firmware"
```

The value must begin with `/` or `~/`. A path such as `/srv/firmware` also qualifies, while a bare `firmware` doesn't meet the rule. The path refers to a folder on the SSH host, not on the developer's own computer.